Claude for Nonprofits, Anthropic's offering with nonprofit pricing for Claude, extends eligibility to certain mission-based healthcare providers. Anthropic names four types as included: independent Critical Access Hospitals, Rural Emergency Hospitals, Federally Qualified Health Centers, and Rural Health Clinics. The eligibility is stated for certain mission-based providers, not for healthcare providers in general.